**Checking what an `mcpdo` connection negotiated**

To learn whether an open connection in the experimental MCP Inspector client `mcpdo` uses the legacy or the modern protocol era, read the `[legacy]` or `[modern]` tag that `connections/list` prints for it. For the exact protocol version that was negotiated, along with the MCP server's info and capabilities, ask about the connection by name. The supported-versions list is included only if the server was probed. That detail comes from `connections/show`:

```bash
mcpdo connections/show <name>
```